**The `webview2` folder on Windows**

The `webview2` folder under Office's `Wef` directory is where the Claude Office add-in's data lives on Windows. It opens when this path is pasted into File Explorer:

```
%LOCALAPPDATA%\Microsoft\Office\16.0\Wef\webview2
```

From there the databases are in `<account>\2\[n]\EBWebView\Default\IndexedDB\`. Folders at that level are named after the origin, meaning the `scheme://host:port` that the add-in is served from. The claude-for-msft-365-install plugin's export-data guide gives `https_pivot.claude.ai_0.indexeddb.leveldb` as an example.